**I read `usage` from the last response of my Claude agent run and took that as the run's token total. Is that the right number?**

It isn't, because a multi-request loop with the Claude API gets usage figures on each response. Keep a running total and add the input and output tokens after every call. The Claude Cookbook's programmatic tool calling tutorial measures its traditional tool calling baseline like this in Python, and it also counts API calls and times the run with `time.time()`:

```python
total_tokens = 0
api_counter = 0
start_time = time.time()

# after each API call in the loop
api_counter += 1
total_tokens += response.usage.input_tokens + response.usage.output_tokens

# when the loop ends
elapsed_time = time.time() - start_time
```

Its function returns the token total, elapsed time and call count along with the final answer and the conversation.